Preparing a slide for leadership, a product manager named Luc writes that the new moderation system "enforces the entire policy deterministically". His engineer asks him to change the line.

The system follows the Claude Cookbook guide "Content policy enforcement with Claude", which names two limits to keep visible. Rules marked `uses_llm_fields` rest on model judgment. The engine evaluates them deterministically, but their input is a field that Claude judged:

```json
{
  "uses_llm_fields": true,
  "when": {"field": "signup_bonus_over_1000", "op": "eq", "value": true}
}
```

The second limit is the ruleset's `uncompilable` list. It holds policy clauses that need systems this pipeline doesn't have, so they were not turned into rules. An accurate slide shows which rules depend on model judgment and which clauses remain uncompilable.